**Scripts showing up in my session**

*A teammate mentioned that with async tools our Claude Managed Agents agent works "through scripts." I've been assuming each tool call is direct and the shell has a single user. What changes?*

Two things are different in a Claude Managed Agents session that uses async tools. First, the agent calls its tools from scripts. Second, several scripts can use the shell, so the single-user assumption doesn't hold for such a session.

The shell-related tool in the built-in toolset, `agent_toolset_20260401`, is `bash`, which runs bash commands in a shell session. Both points are tied to sessions that have async tools. Claude Managed Agents is a beta feature and uses the beta header `managed-agents-2026-04-01`.